Each choice under **This key can read** depends on a setting when an Owner, Primary Owner, or tenant administrator creates an admin API key in the Claude for Government organization admin portal. A choice can be selected only while its setting is on. For **Usage and cost reports**, the setting to check is **Analytics API**. For **Compliance activity feed**, the setting to check is **Compliance API**.